**Q: Hi! I live in the UK and signed up for a paid Claude plan about a week ago, but I've changed my mind. Is it too late to do anything?**

You are still within the window. Customers of paid Claude plans in the United Kingdom (UK) and the European Economic Area (EEA) may receive a refund within 14 days of purchase. Start by looking in your Claude Settings, where the option may be available. The refund is prorated according to your use, so the amount depends on how much you have used the plan since buying it, and it may be less than the full price you paid.